**Q: The Brand Voice plugin's reference file lists traits like Confident, Direct and Innovative. Those get applied to my company's content by default, correct?**

That isn't how it works. The "We Are / We Are Not" table in the voice-constant-tone-flexes reference of Brand Voice, Tribe AI's plugin for Claude Cowork, is only an illustrative example. It shows the format, in which a trait the brand has is paired with a boundary it should never cross, using pairs such as Confident versus Arrogant and Direct versus Blunt or aggressive. During enforcement, the brand-voice-enforcement skill tells Claude to use the "We Are / We Are Not" table from the user's own brand guidelines.